Branchline is a plugin in the Claude marketplace, with its listing at claude.com/marketplace/plugins/branchline. What it does is show a repository's Git history live, placed beside the chat. Git history here means the record of a repository's branches and commits, and Branchline keeps that record in view next to the conversation while a person works with Claude.